**sec-default README: the starting environment stays with the person**

The README of `sec-default`, Claude Code's built-in security mod for organizations, states that a person still decides the environment Claude Code starts in. `PATH`, `LD_PRELOAD` and `CLAUDE_CODE_SHELL_PREFIX` are the person's to set before launch, and also in their own settings files. A managed hook, meaning one the organization defines, starts from that environment like every other child process the engine starts.